`default_config` sets the baseline for the tools of an `mcp_toolset` in Claude Managed Agents, and `configs` adjusts individual ones. An `mcp_toolset` grants the tools of one MCP (Model Context Protocol) server. Setting `default_config: {enabled: false}` switches them off, and `configs: [{name, enabled: true}]` switches the chosen ones on, which produces an allowlist. An entry in `configs` accepts `name`, `enabled` and `permission_policy` only. The `name` is the bare tool name that the server reports. There is no `type` field, and the web settings of `web_search` and `web_fetch` aren't accepted.